**`query()` in `duck.js` and the second read path**

`query()` in `duck.js` is how detectors, `source-row.js` and anything cited read reference data in the fraud-detection skill of Anthropic's anthropics/healthcare repository. It reads DuckDB with an exact, indexed lookup, "one row not a 50 MB grep". The skill's Discovery and Synthesize agents have a second read path. They may grep the raw files, or inspect a table from the command line:

```
duckdb … -c "DESCRIBE t; SELECT * LIMIT 5"
```

That command offers the same discoverability with far fewer tokens.